**Q: In my web app I'd like to drop the live event connection for a while and pick it up later. I assumed that closing the stream kills the query. Is that so in the browser build of the Claude Agent SDK?**

It doesn't have to. Version 0.3.304 of the Claude Agent SDK for TypeScript added two functions to the browser SDK (`@anthropic-ai/claude-agent-sdk/browser`) for this purpose. `suspendSseStream(query)` closes a query's event stream, and `resumeSseStream(query)` reopens it later. The query is not ended in between.

```ts
suspendSseStream(query); // close the event stream
// ...later
resumeSseStream(query);  // reopen it for the same query
```

Pass the same query to both calls. The functions were added to the browser SDK specifically, and they need version 0.3.304 or later.